AI Fluency for Scientists (beta) on Claude Academy includes a part called "Give AI the context and goals it needs". It teaches that AIs tend to give generic answers unless they have context about your work. The remedy has two halves: tell the AI what it needs to know to be helpful, and make that context persist between sessions. Learners come away with an AI that already knows their research, methods and goals, plus five experiments to try with it.